At a museum, the education lead has approved the tone of a Claude-powered audio-guide assistant and wants final say over every prompt edit. So far the developer has emailed her screenshots after each experiment, by which point the eval has already run and the money is spent.

Eval hill-climbing (`/claude-api hillclimb`) is the loop of changing a Claude-powered app and re-running a fixed eval, and it has a setting for this: `approve_each_round`. When it is set, each round shows the user the proposed diff and a one-line rationale, then waits for a yes before running the eval.

A no is still part of the record. The round counts as reverted, and the user's reason goes into `change.md`. If the lead rejects an edit because it sounds too casual for the galleries, that reason stays on file.